**Troubleshooting: three places a Claude integration stalls**

These entries follow reference answers in the July 2024 Claude Cookbook guide to retrieval augmented generation (RAG), which used the Claude Documentation of that time as its knowledge base.

**Symptom: the response has a `stop_reason` of `"tool_use"` and the application does nothing more.**

That value means Claude has decided to use a tool, and the next moves belong to the developer:

1. Extract the tool name and the input from Claude's request.
2. Execute the tool code client-side, meaning in your own application.
3. Return the output to Claude in a `tool_result` content block.

An application that skips these steps never runs the tool, so Claude receives no result.

**Symptom: Python code starts a stream but shows no text.**

With the `anthropic` Python library, calling `client.messages.stream()` is half of the pattern. The text is read by iterating over `stream.text_stream`:

```python
for text in stream.text_stream:
    print(text)
```

Check that the loop exists and that it targets the `text_stream` attribute.

**Symptom: it is unclear where AWS credentials should come from.**

When an integration authenticates with AWS credentials, there are two main routes. The first is to supply the credentials directly: an access key, a secret key and, optionally, a session token. The second is to rely on the default AWS credential providers, which are the `~/.aws/credentials` file or environment variables. If the code passes no keys itself, confirm that the file or the environment variables hold them. The session token is the only optional item among the directly supplied values.